**Authenticating a curl request for one local session**

To fetch a local session from the Claude Compliance API on the command line, send the key as a Bearer token and state the API version:

```bash
curl https://api.anthropic.com/v1/compliance/apps/sessions/local/$LOCAL_SESSION_ID \
    -H 'anthropic-version: 2026-10-21' \
    -H "Authorization: Bearer $ANTHROPIC_COMPLIANCE_API_KEY"
```

No `x-api-key` header appears in this command; that header is optional on this route. The version travels in `anthropic-version`. Those two are the listed headers of `GET /v1/compliance/apps/sessions/local/{local_session_id}`, the retrieve local session endpoint.